**Q: I'm new to the Zoom Video SDK for Web. I have a client object, but where do the camera and microphone controls live?**

They live on the Stream object. The Zoom Video SDK for Web API reference in the partner-built Zoom plugin (in the `anthropics/knowledge-work-plugins` repository) describes a hierarchy: the `ZoomVideo` module at Level 0, the singleton `VideoClient` at Level 1, and Stream at Level 2. Stream handles media operations: video, audio, virtual background, screen share and processors.

You obtain it by calling `getMediaStream()` on the `VideoClient`. Order matters here, because `getMediaStream()` must be called after you have joined the session.

```typescript
const client = ZoomVideo.createClient();
// client.init(...) and client.join(...) come first
// only after the join:
const stream = client.getMediaStream();
```